**Claude Agent SDK: what it is and how it runs**

The Claude Agent SDK lets developers programmatically build autonomous AI agents that have Claude's capabilities. It does the work through a second process: the SDK spawns a Claude Code CLI process as a subprocess and communicates with it over stdin and stdout, the standard input and output streams. Through that channel the agent executes tasks autonomously. In TypeScript, the SDK is the npm package `@anthropic-ai/claude-agent-sdk`.